If `ant apply .` treats the entire NVIDIA OpenShell quickstart directory as a single skill resource, it no longer finds the agent (`./agents/openshell-demo.md`) or the environment (`./environments/self-hosted.yaml`) that Claude Managed Agents sessions depend on. One added file is enough to cause this, because `ant apply` walks the directory passed to it. The quickstart's walkthrough therefore forbids placing a file there under either of two names: `skill.md` or `SKILL.md`.